An auction house upgraded its lot-cataloging agents from 0.18.0 yesterday. The lead developer wants a trial week in which returning to the old version costs no records, and wonders whether something an agent does could close that door.

It could. In self-hosted Claude Managed Agents, releases 0.18.0 and earlier refuse the database once an agent has started a dynamic workflow run, and a failed run counts. From then on, redeploying the old release, which keeps every record, no longer works. The way back is restoring the backup, which loses everything written since the backup started.

To prevent a first run, set `workflows.enabled` to `false` now. The same releases also refuse the database after all servers have had the `skills.store` setting at the same time, even if it was removed later.